**Current-turn thinking: counted or not?**

Counted. When you send a conversation to the Claude API's token counting endpoint (`/v1/messages/count_tokens`), any thinking that belongs to the current assistant turn is included in the `input_tokens` figure that comes back.

The part that varies is thinking from previous assistant turns. Models that keep all prior turns count those older blocks as well, while models that keep only the last turn have them stripped by the API, so they are left out. That stripping applies to earlier turns only, so leave room for the current turn's thinking when you budget a request. The number returned is an estimate and might differ slightly from what message creation actually uses.